**What's the right way to pass a plugin option to a hook script in Claude Code? Putting `${user_config.KEY}` in the command string gets rejected.**

It gets rejected because a shell-form command would let the shell re-parse the option's value. There are two safe routes.

The first is exec form. Add an `args` array to the hook, following this pattern:

```text
{"command": "<executable>", "args": ["${user_config.KEY}", ...]}
```

With `args` present, every `${user_config.KEY}` reaches the executable as a single argument, and no shell sits between Claude Code and your program.

The second is to take the `${user_config.KEY}` reference out of the command altogether. Your script can then get the value from the hook's environment, where it is available as the variable `$CLAUDE_PLUGIN_OPTION_<KEY>`.